Once the zip file exported from your old computer is on the new one, you load it into Claude Desktop on Claude for Government from the **Import & export** page in **Settings**. Select **Import** and then **Choose file** to pick the file. After **Continue** and a second **Import**, the app wants to know whether the export is yours. For a file that you created yourself, the choice is **Import as my own**.